An ad platform's conversion count flatters a campaign because it takes in people who saw the ad and phoned later with no click. The CRM (customer relationship management system) gives a more conservative figure linked to money the owner collected, making it the one to steer by. A sample report shows both: 34 platform conversions against 19 CRM leads, 6 closed and USD 9,400 in jobs. It appears as the "good" ROI example in the gotchas file of ad-manager, a skill in Anthropic's Small Business plugin.